**Is saving just Claude's text enough for my history?**

*For months I've pulled the text out of each Claude Messages API response and stored that as the assistant turn. Now I'm adding tools. Does that still work?*

Not for responses that use tools. You need to preserve the entire content structure, including all blocks. Such a response typically holds a text block plus a tool use block, which names the tool to call and its parameters, and extracting only the text drops the tool use block. Append the complete content instead, as in this Python pattern:

```python
messages.append({
    "role": "assistant",
    "content": response.content
})
```

Passing `response.content` whole keeps both blocks, so future API calls have the full conversation context.